**Q: A tutorial told me to run `claude mcp add documents uv run main.py`. I thought `documents` was a folder that Claude Code would index, but I don't have a folder by that name. What is this line doing?**

`documents` isn't a folder path. It is the name given to an MCP (Model Context Protocol) server that the line adds to Claude Code.

```bash
claude mcp add documents uv run main.py
```

Read it in three parts. `claude mcp add` is the Claude Code command for adding a server. `documents` is the server name, and you could swap in any name you like. The rest, `uv run main.py`, is the command that starts the server. So the line registers a server called "documents" that is launched with `uv run main.py`.